Amara runs release engineering for a ticketing platform. During a trial she told the automated security review to fail on no finding at all, so she is surprised when the job goes red.

In the Claude Security GitHub action, `fail_on` sets which findings fail the pull request job, and `never` means no finding does. Some problems with the scan itself still fail it under `never`:

- The scan fails.
- It runs outside auto mode.
- It reports less than the job's `scan_effort`.
- It leaves no complete report, unless the pull request changes no files.

Amara should check those four causes. Two other conditions, an unverified report and a scan that lost agents, fail the job under every `fail_on` value except `never`, so they will matter once she tightens the setting. A scan of a sparse checkout, or one that skipped a top-level folder, can still pass.